A brewery's inventory assistant calls Claude, and its sole developer has been piecing together what she knows about the model from forum threads and screenshots that colleagues forward. She wants Anthropic's own detailed write-up instead.

That write-up is the model's system card or model card, a document containing detailed documentation of one Claude model or a group of them. The Claude Platform docs collect links to these documents on a page titled "Model cards":

https://platform.claude.com/docs/en/resources/overview

Each entry there has a title, a one-line description and a link. She finds the title that names her model and follows it. If the assistant uses Claude Sonnet 5, for example, the entry is the Claude Sonnet 5 System Card. Most titles end in "System Card", while the Claude 3 and Claude 2 documents end in "Model Card".